`console` and `server` are the two blocks that must not be duplicated when you add email settings to self-hosted Claude Managed Agents. If the settings file has two `console` sections, the server doesn't start, so add `url` to the section that already exists. A repeated `server` block in the Kubernetes Helm values fails more quietly: Helm keeps only the last of two blocks with the same name and shows no error. Put the email settings under `config` in the `server` block you have.